**Someone told me the Productboard connector has tools for fields and portals as well. True?**

True. The Productboard connector for Claude lists four tools in that area. Three relate to fields: `entities_list_entity_field_names`, `entities_list_field_options` and `entities_manage_field_options`. One relates to portals: `entities_list_portals`. All four are among the 11 tools whose names begin with `entities_`, out of 24 tools altogether. The connector lets Claude work directly with data in Productboard, the product management platform where teams capture customer feedback, plan features and initiatives, and write specs. Using it requires a Productboard workspace admin to turn on MCP access first, and Claude sees only what you can see.